Adding up token counts across several events of a Claude Messages API stream would count the same tokens more than once, since each reported figure already includes what came before it. Code tracking token use should treat the numbers as running totals. These cumulative counts are the ones in the `usage` field of `message_delta`, the event type that follows the content blocks and precedes `message_stop`.